Two years of tweaks sit in the system prompt of a pet-care advice line, and its effort level was chosen in tests on Claude Fable 5. The code now runs cleanly on `claude-fable-5-2`, and the developer asks whether anything is left to do.

Three re-tuning steps finish the migration to Claude Fable 5.2:

1. **Repeat the effort sweep.** Effort controls how deeply the model thinks. Claude Fable 5.2 supports all five levels and defaults to `high`. Run the product's own evals across the levels again.
2. **Re-baseline cost and latency.** Take new measurements, since prices changed: $8 USD input and $40 USD output per million tokens, down from $10 and $50 on Claude Fable 5.
3. **Review inherited instructions.** Go through the system prompts, skills and other instructions designed for earlier models before carrying them over.